**The admin permission that lets members widen their own access**

One delegated permission in a Claude Enterprise organization needs particular caution, because its holders can give themselves more access than they started with. They are able to create and edit groups and roles, and nothing excludes the custom role they themselves hold from those edits. Only trusted security and IT administrators should receive it. The setting in question is the Identity & Access admin area at the Manage level.